A backend sandbox that saved files one folder too deep caused Firecrawl's agent product to display the prior answer's results table on follow-up questions. The nine-line fix passed all four production QA checks. It was the second attempt: the initial diagnosis pointed at frontend polling, with the server noted as a possibility, and that fix failed when Claude tested it. Firecrawl's team closed the frontend pull request rather than ship a change that wouldn't have worked. Anthropic's case study describes this investigation as running in a Slack thread through Claude Tag, its agent for team channels.